How does Claude learn what kinds of tools are worth searching for when their definitions are not loaded up front? A developer can tell it in a short passage of the system prompt naming the categories, such as tools for Slack, GitHub, and Jira. A second practice improves discovery over time: tracking the tools that Claude finds and rewriting descriptions in response. Both are optimization tips for the tool search tool in the Claude API.